`cp -a` is the command for copying the `agent-identity` directory into the new Compose directory when self-hosted Claude Managed Agents is upgraded on Docker Compose with agent identity. Put `sudo` in front of it if root owns the directory. Inside `agent-identity` is the key that signs agent tokens. After the copy, make the same `volumes:` edit you made before, this time in the new `docker-compose.yml`. Both actions are needed at every upgrade.